An engineering manager has three requests waiting: vet everything the web app depends on, vet one package a developer wants to add, and clear an internal tool for public release. The `oss-review` skill in the ip-legal plugin of Anthropic's claude-for-legal repository treats these as three scopes with different analysis paths.

A dependency list can be `package.json`, `requirements.txt`, `go.mod`, `Gemfile`, `Cargo.toml`, `pom.xml`, a software bill of materials (SBOM) in SPDX or CycloneDX format, or a lockfile; every entry is classified and the obligations are rolled up. A single library is classified, and its transitive dependencies are walked if available. For outbound code, the team's own code to be open-sourced, Claude checks what is embedded directly and transitively, whether the chosen outbound license is compatible with all embedded licenses, and whether the LICENSE and NOTICE files are correct.

```
/ip-legal:oss-review ~/code/my-project/package.json
/ip-legal:oss-review redis
```